Research, signals, plays, radar and worksheets each appear in the tool names of a Claude marketplace plugin for finding public sector opportunities early. The matching tools are `run-research`, `research-column` and `list-entity-research` for research, along with `preview-signals`, `run-play`, `radar-action` and `create-worksheet`. The plugin that lists them is Pursuit, whose page on claude.com names 24 tools in total.